A self-managed sandbox for programmatic tool calling is a container on the developer's own infrastructure where the tool-calling code that Claude writes runs under security restrictions, for example no network egress. Those restrictions affect any tool that requires external resources: the developer needs a protocol for running such tool calls outside the sandbox. Responsibility for both the infrastructure and the inter-process communication falls on the developer, which is a main disadvantage of self-managed sandboxed execution.